**Sonnet and haiku additions to anthropic-sdk-typescript in 2024**

On 2024-03-13, Anthropic's TypeScript SDK gained a haiku model in version 0.18.0, and on 2024-11-04 it gained a new haiku model in version 0.32.0. Between those two dates, on 2024-06-20, version 0.24.0 introduced a Sonnet model whose identifier ends in the date of that release: `claude-3-5-sonnet-20240620`.